An operations manager at a landscaping firm stores many kinds of information in Hive: job plans, crew hours, customer records, sign-offs and team targets. Before he connects an AI assistant, he wants to know whether it can reach all of these or only a task list, and whether it can change records as well as look them up.

The Hive plugin in the Claude marketplace connects Claude to a user's Hive workspace, and its listing names what Claude can then work with. Claude can find and update projects, actions, comments, approvals, goals, resources, timesheets, CRM records, and more.

For this manager, crew hours fall under timesheets, customer details under CRM (customer relationship management) records, and team targets under goals. The listing says "find and update", so the connection covers changing records as well as locating them. Access stays within his existing workspace permissions.